A UI engineer wants to find the code behind two displays in a carrier demo: the side-by-side plan table that shoppers see and the per-plan view that staff see. In the telecom example (ACME Mobile) of Anthropic's anthropics/commerce-agents repository, each has its own file under `api/`.

`api/plan_matrix.py` registers `present_plan_comparison` on the storefront. Every cell of the comparison is filled from products the session has seen, plus the subscriber's plan and usage. A prompt such as "What plans would actually fit around 15GB a month? Show them side by side" is the kind of request the matrix serves.

`api/plan_mix.py` handles the other surface. It registers `present_plan_mix` on the merchant portal and builds it from `plan_mix_rows`. She edits the first file for the shopper's table and the second for the portal's plan mix.